Traffic flows both ways when Claude syncs an organization plugin marketplace from a company's own GitLab server. Inbound, Anthropic's outbound IP addresses have to reach it over HTTPS at a hostname that resolves to a public IP. Outbound, the server sends automatic-sync webhook deliveries to `api.anthropic.com` over HTTPS. A server whose TLS certificate comes from a private certificate authority also calls for supplying that CA's PEM certificate. These are the prerequisites for a self-managed GitLab instance in the beta GitLab sync on Team and Enterprise plans.